**Q: I signed in with `ant` inside WSL, then launched my script from the Windows side, and it acts as though I never logged in. Did the sign-in fail?**

The likelier problem is where the script runs. When you sign in with the `ant` CLI inside Windows Subsystem for Linux (WSL), run your code inside WSL as well so that it finds your sign-in.

On Windows, you can install the CLI in WSL with the same curl command that macOS and Linux use:

```bash
curl -fsSL https://platform.claude.com/install/ant.sh | sh
```

So keep all three steps in WSL: install the CLI, sign in to your Claude Console organization, and start your script. Try launching the script from your WSL shell.